Moving memories from another AI service into Claude starts in the old service: a prompt there asks it to write out its stored memories. The person then opens Claude's import screen, pastes that output, and submits it. These three stages of export, open, and paste make up Claude's memory import flow. Because the feature is experimental, some imported memories may not be incorporated, and Enterprise organizations using the legacy memory experience can't currently use it.